Tomás, a paralegal on a sell-side team, is copying contract names from diligence notes into a disclosure list and rereading the purchase agreement each time to check whether an agreement counts as material. He also has a new deal starting next week.

The Corporate Legal plugin for Claude Cowork has a skill for each need. Running /material-contract-schedule builds the material contracts disclosure schedule from diligence findings. It applies the purchase agreement's Material Contract definition and formats the result according to the agreement's schedule format. For getting started, /cold-start-interview runs a house cold-start interview covering the request list and prior memo, with a per-deal pass for context specific to the deal. If his admin manages plugins, Tomás may find that Corporate Legal isn't available yet.